**A teammate told me the Claude SDKs quietly clean up unsupported schema constraints for structured outputs. I'm writing Java, so can I count on that?**

No. Your teammate is describing what most Claude SDK helpers do: they strip constraints that structured outputs doesn't support, such as `minimum` or `maxLength`, and move them into field descriptions. The Claude Java SDK performs no such transformation.

Java uses local schema validation instead. This is a check the SDK runs on the schema derived from your class, without sending a request, and `outputConfig(Class<T>)` performs it. An unsupported constraint is rejected by that check instead of being rewritten. In Java, expect a rejection in the cases where most other helpers would simplify the schema for you.